Certain rider reports never get through a bike-share operator's triage step, even on a second try. The prompt tells Claude Opus 5.6 to label each one "urgent" or "routine", while the schema's `enum` lists "high", "medium" and "low".

On Claude Opus 5.6 and Claude Sonnet 5.6, Claude API structured outputs end in `stop_reason: "schema_enforcement_failed"` when the output never matches the schema. One resend can succeed. If it fails again, check that the prompt and the schema ask for the same keys and values. Here they don't, so one of them needs rewriting.

Other reports may fail for a different reason: the text gives no bike number although the schema requires one, or it describes a case the schema can't express. Resending rarely helps with these, so log the request or pass it to a person.